**A user asks for two things: a compound interest calculation and a look at the logs on their own machine. My app offers Claude both the code execution tool and a bash tool we run locally. Which job goes where?**

The calculation belongs in `code_execution`, Anthropic's sandboxed environment, which is the choice for general-purpose computation. The logs call for your client-provided bash tool, since that is the one to use for the user's local system, files or data. Put the split in the system prompt:

```text
- Use the code_execution tool for general-purpose computation in Anthropic's sandboxed environment
- Use client-provided execution tools (e.g., bash) when you need access to the user's local system, files, or data
```

The two environments don't share files or variables, so any value needed in both has to be passed explicitly.